**Where are retention and purge defined for merchant-agent memory in commerce-agents?**

They are not merchant-specific. For the reference merchant agent in Anthropic's anthropics/commerce-agents repository, the memory write filter, retention, delete, purge and the `enable_memory` setting all follow the shared rules. The commerce-merchant-operations skill, part of the commerce-builder Claude Code plugin, describes the merchant agent and refers readers to the commerce-trust-safety skill for those rules. What is particular to the merchant agent is the key (`merchant_id`, via `memory_subject` in `merchant_agent/executor.py`) and its extraction prompt in `merchant_agent/memory.py`. For how writes are filtered, how long memories last, or how they are removed, read commerce-trust-safety.